**Code review: a Python helper written against older beta shapes**

This Python function reads a beta user profile from the Anthropic API as a parsed JSON dictionary. It predates version 2.17.0 of the `ant` CLI (2026-12-07), which changed that resource.

```python
BETA = "user-profiles-2026-09-04"

def summarize(profile):
    return (
        profile["external_id"],
        profile["external_user_onboarded_at"],
        profile["trust_grants"],
    )
```

**Comment 1: the beta value pins the old format.** Passing `user-profiles-2026-09-04`, or `user-profiles-2026-08-18`, returns the older format. The updated types do not describe it, so drop this constant when migrating.

**Comment 2: all three fields were removed.** Their replacements are `external_user_details.reference_id`, `external_user_details.onboarded_at` and `programs`:

```python
def summarize(profile):
    details = profile["external_user_details"]
    return (
        details["reference_id"],
        details["onboarded_at"],
        profile["programs"],
    )
```

**Comment 3: attestations need their own beta value.** If this helper later reads or writes `policy_attestations`, the request must pass `platform-efs-attestation-2026-11-05`. Values there are objects, and null withdraws one. The eligibility list methods are the exception, because they send that beta value themselves.

**Comment 4: check plugin imports in the same pass.** The `ant` release notes for 2.20.0 (2026-12-14) reported a rename in the SDK libraries that affects beta plugin callers. The error and details types for `plugin_name_taken`, `registration_pending`, `scan_failed`, `scan_pending`, `skill_name_taken` and `unsupported_charset` lost the Beta prefix and moved out of the beta namespace. Plugin types formerly nested under each use became shared named types. Any module that refers to the old names needs updating.